Caylent Accelerate, the agentic delivery system that the cloud consultancy Caylent built on Claude, keeps everything inside the customer's AWS account. According to Anthropic's case study on Caylent, no data transits to external systems and no customer data is used for model training. An AWS CloudTrail audit log captures every AI-assisted action that Accelerate takes.